Sketching screens for a carpool-matching website, a developer draws his own form with email and password boxes for people who want to use their Claude account. That screen isn't his to build.

With Sign in with Claude, a beta feature of Claude Platform, users sign in on Claude's side. In Step 1, the user clicks the Claude sign-in button and the back end answers with a 302 redirect to the authorization endpoint:

```text
https://auth.claude.com/oauth/authorize
```

There the rider signs in to Claude and approves the carpool app. The URL's query string carries the client ID, redirect URI, scopes, `state`, `nonce`, and a PKCE code challenge (the `S256` hash of a random verifier), plus `response_type=code` and `code_challenge_method=S256`.

If he later ships a mobile app that waits for the result, the sign-in must be completed on the device running that app, or someone else can be signed in as the user.